**Q: Quickest way to preview a raw YUV capture from the Zoom Windows Meeting SDK?**

Use ffplay and describe the format on the command line. The zoom-meeting-sdk-windows skill in the partner-built Zoom plugin (anthropics/knowledge-work-plugins) gives this command:

```cmd
ffplay -video_size 1280x720 -pixel_format yuv420p -f rawvideo output.yuv
```

Here `output.yuv` is the captured file. The `-video_size` flag gives the frame dimensions, and 1280x720 is only the skill's example size, so substitute the dimensions of your own capture. The `-pixel_format yuv420p` flag selects the I420/YUV420 planar format, and `-f rawvideo` declares raw video with no container. The format has to be spelled out because a raw YUV file has no header.